An opera house on Claude Enterprise has a script that labels every employee's Claude cap with the reason behind it. The developer wrote a lookup that covers four cases and throws an exception on anything else.

The four cases are right for the Spend Limits API. Each member's row from `GET /v1/organizations/spend_limits/effective` has a `source` field naming the level that the limit resolved from: `user` for a per-user override, `seat_tier`, `rbac_group` or `organization`. A stage manager whose row says `seat_tier`, for example, has no personal override and inherits the tier's limit.

The exception is the mistake. Scope types in this API are an open set, so the script should fall through on a value it doesn't recognize, perhaps printing a generic label, and carry on with the remaining members. Reading these rows takes an Enterprise Admin API key with `read:spend_limits`.